**Q: What's the Linear plugin in the Claude marketplace?**

The Linear plugin is an issue tracking integration that connects Claude Code to Linear's issue tracking platform. It is listed in the Claude plugin marketplace at claude.com/marketplace/plugins/linear, where its summary opens with the words "Linear issue tracking integration." Once Claude Code is connected through the plugin, you can work with your Linear issues, projects and workspaces from Claude Code itself. The listing covers creating issues, managing projects, updating statuses and searching across workspaces, and it includes a link to view the plugin's source.